Where should test cases go? A high school chemistry teacher asks this after building a skill that turns lab notes into worksheets. He wants his tests stored where the skill-creator plugin, from Anthropic's repository anthropics/claude-plugins-official, defines them.

In skill-creator, the evals for a skill are defined in `evals.json`, located at `evals/evals.json` within the skill directory. The file has two top-level fields. The first, `skill_name`, is a name matching the skill's frontmatter, so the teacher copies the name from there. The second is an `evals` array that holds the individual test cases. The schema's sample looks like this:

```json
{
  "skill_name": "example-skill",
  "evals": [
    {
      "id": 1,
      "prompt": "User's example prompt",
      "expected_output": "Description of expected result",
      "files": ["evals/files/sample1.pdf"],
      "expectations": [
        "The output includes X",
        "The skill used script Y"
      ]
    }
  ]
}
```